# Tutorial: pair tool calls with their results in an Inference hooks transcript (Python)

Suppose your AI security server for Inference hooks, a Claude Enterprise feature, needs a per-call view of tool activity in a prompt frame. This Python function builds one:

```python
from collections import defaultdict

def tool_activity(frame):
    calls, results = {}, defaultdict(list)
    for message in frame["messages"]:
        for block in message["content"]:
            if block["type"] == "tool_use":
                calls[block.get("id")] = block
            elif block["type"] == "tool_result":
                results[block.get("tool_use_id")].append(block)
    return calls, results
```

**Step 1: walk every message.** Roles are `user` or `assistant`, and tool results sit under `user`, as in the public Messages API. Don't index by position: a turn whose blocks are all excluded is dropped, so two messages with the same role can be adjacent.

**Step 2: join on the ID.** A result's `tool_use_id` is the `id` of its `tool_use` block.

**Step 3: keep a list per ID.** With async tools, an application can answer a call immediately and deliver the real output after the conversation has moved on. Each arrives as its own `tool_result`, so one ID can have several results.

**Step 4: read the data.** The call supplies `tool_name` and `input`, the arguments the model passed. `tool_info` (who runs or provides the tool) appears only on tool call frames and is otherwise omitted, never `null`. The result supplies `content`, which is text with its parts joined by newlines, and `is_error`. Images and other binary parts become placeholder markers; raw bytes are never sent.

If a rule needs only the tool's identity, skip the join: each `tool_result` carries its own `tool_name`.